Scheduled tasks in Claude Cowork let a user save a task once and then reuse it in either of two ways. The saved task can be run on demand, or it can be set to run on a cadence, meaning a recurring schedule. Anthropic's Claude Cowork product guide gives three example cadences: every Monday morning, every quarter close and every Friday at five.